Friction-based mitigations, as Anthropic's guide on Zero Trust for AI agents describes them, are defenses whose value comes from friction rather than from a hard barrier. The guide's examples include extra pivot hops, rate limits, non-standard ports and SMS-based MFA (multi-factor authentication). According to the guide, these mitigations degrade significantly against an adversary that can grind through tedious steps at scale. It adds that agentic attackers have unlimited patience and near-zero per-attempt cost.